**I call `feed_messages` in my `each_message` block and it suddenly blows up after compaction kicks in. Should I just push onto the messages array instead?**

Don't push onto it: editing the array in place is not detected while a compaction is in progress. To change messages in a way the runner notices during a run, assign `runner.params = …` or use `#feed_messages`.

The error you hit is deliberate. In the Anthropic Ruby SDK's beta tool runner with the `compact-2026-09-04` beta, while an `#each_message` or `#each_streaming` block is handling the compaction response, both `#feed_messages` and assigning `runner.params = …` with different `messages` raise an `ArgumentError`, because that response is about to replace the messages. Other params can still be changed at that point. Skip your message change when `stop_reason` is `:compaction`.